The Claude for Teachers plan for individual teachers serves verified K-12 teachers across US school systems and is free. It provides an account with access to premium Claude features, Skills for teaching workflows, and connectors to evidence-based curriculum, among them Learning Commons, which supplies academic standards for all 50 states. Anthropic's plan description states that models are never trained on teachers' conversations.